Start with a flat list of intents such as Software Installation, Hardware Troubleshooting, Order Status and Product Information. First arrange them as a tree: the first two go under Technical Issues and the last two under General Inquiries. Then give every level of the tree its own Claude classifiers, so that a ticket can be sorted into a parent category and refined further beneath it. The tree is called a taxonomic tree structure, and the series of classifiers built on it makes a cascading routing approach possible.